**Identity profiles in @Claude configuration**

@Claude is the agent that responds when someone tags `@Claude` in a connected chat surface, backed by remote Claude Code sessions. Its settings inherit from organization to workspace to channel. Anthropic's claude-tag-troubleshoot plugin, a Claude Code plugin for setting up and debugging @Claude, includes a reference skill called `config-guide`. Several of that skill's best practices concern identity profiles. A profile can carry plugins, GitHub permissions and network rules, and it is bound to a scope: the whole organization ("org scope") or particular agent scopes such as channels.

The first recommendation is about where plugins belong. The guide says to put them on identity profiles and not directly on agent scopes. Binding a profile at org scope makes its plugin available everywhere in one step. An administrator who attaches the same plugin to each agent scope has to add it again for every new channel and keep all of those attachments in sync by hand.

Access is treated differently, because reading and writing should not have the same reach. The guide recommends two profiles. One has read-only GitHub permissions and broad network rules, and it is bound at org scope so that every session can read. The other has write permissions, and it is bound only to the specific agent scopes (channels) where Claude should be allowed to push or merge.

The reason that `config-guide` gives for the split is that it limits blast radius: with the write profile confined to chosen channels, a misconfigured or experimental channel can't accidentally write to production repos.